Working from a client's office on guest Wi-Fi, a consultant named Beatriz tries to add her project tracker to her claude.ai account from the terminal. Claude Code stops with `Claude Code couldn't read your claude.ai connectors`.

She ran `claude mcp add --web`, which registers a remote MCP (Model Context Protocol) server on claude.ai as a connector. Four checks apply to this message:

- A claude.ai login is active in Claude Code.
- Connectors are not turned off.
- `CLAUDE_CODE_SAFE_MODE` is not set.
- The network allows claude.ai.

Given the unfamiliar network, Beatriz begins with the last one and then goes through the others.

A similar-looking message, `Claude Code couldn't reach claude.ai`, has a shorter fix. She tries the command again, and if it keeps failing she checks her network connection.